Daniel, a data analyst at a furniture retailer, writes the occasional script to clean sales reports. When a review points out a problem, he often understands the complaint but is slow to make the change by hand, and he wonders whether the reviewer can make it for him.

The CodeRabbit plugin for Claude Code can do that under one condition. The plugin, which brings AI-powered code review into Claude Code, can automatically apply recommended fixes when code generation instructions are available. Daniel should read that condition carefully, because the automatic fixing is tied to those instructions being available. His starting point is the review itself: once the CodeRabbit CLI is installed and authenticated, which the plugin requires, he runs `/coderabbit:review` on his changes.